**Laying out space for a Claude button**

Forty pixels of height is what to plan for when the page's root font size is 16 pixels and the button text is at its default 14 pixels. Inside, a 20 by 20 pixel logo sits 10 pixels from words set at weight 500 in the system's sans-serif font. Padding is 12 pixels at the sides and 8 pixels above and below, enclosed by a 1-pixel border with an 8-pixel corner radius. These measurements describe the default Claude button for sign-in and Linked billing in Claude Platform OAuth (beta).